**Three stop reasons in the Claude Messages API: `max_tokens`, `stop_sequence` and `tool_use`**

Each successful Claude Messages API response carries a `stop_reason` field that explains why generation ended. Three of its values trace back to parameters that the developer put in the request.

The value `max_tokens` reports that Claude used up the token allowance given in the request's `max_tokens` parameter. What came back is cut short, and the application can send another request to get the rest.

The value `stop_sequence` reports that Claude hit one of the custom strings listed in `stop_sequences`. Since the list can hold several strings, the response has a separate field, also named `stop_sequence`, that identifies the one that fired.

```python
client = anthropic.Anthropic()
response = client.messages.create(
    model="claude-opus-5-6",
    max_tokens=1024,
    stop_sequences=["END", "STOP"],
    messages=[{"role": "user", "content": "Generate text until you say END"}],
)

if response.stop_reason == "stop_sequence":
    print(f"Stopped at sequence: {response.stop_sequence}")
elif response.stop_reason == "max_tokens":
    print("Response was cut off at token limit")
```

In this Python SDK example, the first branch prints which of the two strings ended the output, and the second reports truncation.

The value `tool_use` reports that Claude is calling a tool and that your code has to run it. Handling it by hand means walking through `response.content`, picking out each block whose `type` is `"tool_use"`, running the tool identified by `block.name` with the arguments in `block.input`, and sending the result back so that Claude can write its final answer. Most implementations should use the tool runner instead, which takes care of executing tools, formatting their results and managing the conversation automatically.